Output from a Claude Code subagent sometimes comes back to Claude marked as partial. Claude Code applies that mark when the subagent's run ended because it reached its `maxTurns` limit. To get the remainder of the task done, Claude can resume that subagent, which continues the existing work with its conversation history instead of beginning as a new instance.